At an online auction house, Claude Fable 5.2 writes lot descriptions. Sellers waiting on screen get requests with `speed: "fast"`, and back-catalog jobs run at standard speed. One afternoon the quick requests return `429` errors while the back-catalog jobs continue untouched. The developer's workaround is a fixed pause picked by guesswork.

Those quick requests use fast mode, which has a dedicated rate limit that is separate from standard rate limits. One can be exhausted while the other still has room. When the fast mode limit is exceeded, the API returns a `429` error with a `retry-after` header that says when capacity is available. The developer should wait for the delay in that header and drop the guessed pause.

On Claude Models on Google Cloud (Google managed), the arrangement differs: Google Cloud manages rate limits and quotas there.